**Q: So I run our MakeBox workspace, and a new colleague starts Monday. Is there anything in the Claude plugin that tells me how to bring her on?**

Look at ai-crm-team, a component of the AI CRM by MakeBox plugin in the Claude marketplace. It explains three things that an owner does in the MakeBox MCP workspace: adding a colleague, allocating a paid seat, and assigning module permissions. For your new hire, that covers getting her added, giving her a seat and setting her permissions. The listing describes the seat as paid, and it describes the component's role as explaining how the owner carries out these steps. The plugin itself works with an authorized CRM (customer relationship management) location through MakeBox MCP.